**Q: I'm new to Zoom Apps. When I open my app in a regular browser tab, `config()` throws. I assume that's normal outside Zoom?**

Yes, that's expected. The Zoom Apps SDK's `config()` throws an error when the app is not running in the Zoom client. The troubleshooting guide in the Zoom plugin (from Anthropic's knowledge-work-plugins repository) recommends wrapping the call in try/catch and showing a browser fallback UI:

```javascript
try {
  const config = await zoomSdk.config({...});
} catch (error) {
  // show browser fallback UI
}
```

A failure inside Zoom is a different matter: there, check that your capabilities match your scopes. The guide also covers `config()` hanging forever, which it attributes to the SDK not being initialized, and for that case it recommends a 3-second timeout fallback.